Narrowing a file listing to one Claude Managed Agents session brings a beta requirement into an API that otherwise has none. Ordinary requests to the Claude Files API go out header-free now that the API is out of beta. Managed Agents is still in beta, however, and the session-scoped form of the listing needs its header: a `files.list` request that uses the `scope_id` filter must carry `managed-agents-2026-04-01`.